**List organizations (Compliance API)**

List organizations is an endpoint of the Compliance API in the Claude API. It is called with the HTTP method GET on the path `/v1/compliance/organizations`, and it lists the organizations that sit under the parent organization. Each entry in the result describes one of those organizations, with its name, its UUID and its creation time.

```
GET /v1/compliance/organizations
```

Both of its query parameters, `limit` and `page`, are optional, so the path can be requested with no query string at all.